# Troubleshooting: a linked customer's requests can't be billed

**Applies to:** Linked billing (beta) on the Claude API, the Claude Platform OAuth feature that charges requests from an OAuth app to a customer's linked Claude organization.

**Symptom:** Requests with `bill_to` set to `user_profile` in `billing_policy` return a 402, and the customer says that their account has credit.

**What the response tells you:** The Claude API can return a 402 when nothing on the billed organization's account is able to pay. The related error is `linked_organization_spend_limit_reached`. It doesn't distinguish missing credit from a spend limit, so check both with the customer.

**Check 1: the right account.** The organization being billed is the one whose credit counts. When your app bills a customer, that is the customer's organization. When another company's app bills you, it is yours.

**Check 2: the kind of credit.** Credit bought in the Claude Console for the billed organization can pay. An organization on invoiced billing is invoiced for these requests. Some promotional credits from Anthropic can't pay, including the monthly API credits included with Claude Max, Ultra, and Team plans. Credits from Anthropic's partner, VC, and startup programs are also ineligible.

**Check 3: limits.** Ask whether the customer reached the spend cap that they set for your app or their organization's monthly spend limit.

**Related symptom:** Every billed request has been refused since the customer linked. Ask whether they pay through a cloud marketplace (AWS, Google Cloud, or Azure). Such an organization is turned away either at linking or on each billed request, so linking successfully proves nothing about billing. An organization with only a Claude subscription never gets that far, because it can't link an app.